Jeff Rubin, Chief Digital Officer at Syracuse University, said the biggest thing he is trying to do with Claude is to "fundamentally change pedagogy," meaning the way teachers teach and students learn. In his view the pattern of lecture, notes and assessment hasn't changed in over a hundred years. Whether a class holds 200 students or 15, he said, a professor cannot individualize the teaching to reach each student where they are, but AI is going to make that possible.